**Q: Any quick way to find out what our logging really detects? I've got maybe half a day.**

Try Atomic Red Team, an open-source library of small, safe tests mapped to techniques in MITRE ATT&CK, the standard vocabulary of attacker techniques that most detection tools already use. Anthropic suggests it in the post "Preparing your security program for AI-accelerated offense". Run a handful of the tests and check which ones your existing logging actually detected. Anthropic describes this as a one-afternoon exercise that produces a concrete coverage map, so you finish knowing which of the tested techniques your logging caught and which it missed.